**Q: I sent my Managed Agents session an image by URL and the link turned out to be broken. I expected the whole turn to crash, but the agent answered anyway. What happened?**

The agent went on without the image. In the Claude API's beta Managed Agents sessions, an image or document whose URL cannot be downloaded produces a `session.error` event with `error.type` set to `media_download_failed_error`. Its `retry_status` is always `retrying`, because the session keeps running without that content block.

The reply you received was therefore produced without the image. The error's `event_id` and `content_index` fields point to the block that was dropped, and either can be null when the event or position is not known.